**Someone told me agents can just take care of Form PF for us, start to finish. Is that what Anthropic says?**

That overstates it. Anthropic's guide "The AI investment firm" describes a supporting role in regulatory filings: agents assemble the data and draft a comparison with the prior filing, and that work is for the preparer. The guide's examples of such filings are Form PF and Form ADV in the US, and Annex IV reports under the AIFMD in the UK and EU. The two tasks it assigns to agents are gathering the data and drafting the comparison against the previous filing.